"Installed by default" and "Required" are two installation preferences in a Claude plugin marketplace, which Team and Enterprise owners create to distribute plugins. Both install a plugin automatically across the organization, and they differ in what members can do afterward. A plugin marked "Installed by default" can be turned off by a member. A plugin marked "Required" can't be turned off or removed by members.